A support technician at an events company gets a ticket: a panelist's Windows app says it cannot begin recording, although video and audio work. The app runs a preliminary check, `canStartRecording()`, a method of the Zoom Video SDK's `IZoomVideoSDKRecordingHelper` that returns a `ZoomVideoSDKErrors` value, and that check came back with an error.

According to the Zoom plugin's Windows Video SDK cloud recording guide, there are three causes. The user is not the host or has no recording permission, cloud recording is not enabled for the account, or a recording is already running. The suggested fix is to check permissions and account settings.

The technician can therefore ask whether the panelist is the host or was granted permission, confirm that the account has cloud recording enabled, and find out whether the session is already being recorded.